Reversibility is a useful criterion for choosing which actions of a Claude API agent to gate, that is, to hold until the user confirms. Actions that are hard to reverse are the ones to consider: external API calls, sending messages and deleting data. Each is a natural candidate for a dedicated tool, a tool defined for that action alone, because the harness (the developer's code that handles tool calls) can intercept such a call and ask the user first.